**Why unused skills still consume context in Claude Code**

A skill that nobody has invoked for weeks can still take up context in each turn of a Claude Code session. The charge repeats turn after turn and grows with the number of skills presented to Claude. Its cause is the skill listing, where each entry is included on every turn regardless of use. Only the full `SKILL.md` body waits until the skill runs, which means an idle skill is not free as long as it stays listed.